**My one-machine pilot of Claude Desktop with Claude for Government works. Do I have to rebuild that configuration from scratch for our device management tool?**

You can export it from the pilot machine. Reopen the configuration window you used to enter the bootstrap address (the address that points the app at Claude for Government). It is Configure Third-Party Inference, in the Developer menu, which you reach by turning on Developer Mode from the Help menu.

In that window, use Export. It makes files for your management system, ready for the fleet rollout. For that rollout, configuration goes out as device policy: a configuration profile on macOS, and machine policy on Windows.